**Customizing Claude Code spell checking: program, dictionary, underline**

Suppose you want Claude Code to check your prompt input with hunspell, use hunspell's `en_GB` dictionary, and mark unknown words in yellow. All three choices go in the same place where you enabled the feature:

```json
{ "spellcheck": { "enabled": true, "checker": "hunspell", "language": "en_GB", "color": "yellow" } }
```

The program choice, which may also be `aspell` or `ispell`, is the `checker` field; the dictionary is `language`; the underline shade is `color`. Each is added next to `enabled` inside `spellcheck`.